When a request to the beta Claude Tag API adds a repository under a name it used to have, and that repository is available to the organization, the request fails with status 400. The error supplies the up-to-date value: `current_names` in the details maps every outdated entry, spelled as the request sent it, to the entry the repository has now. This failure is reported as `repository_renamed`, with details typed `BetaRepositoryRenamedErrorDetails`.